**Q: My script juggles the client, model name, system prompt and history as four globals. How would you bundle them for a Claude chatbot in Python?**

Put them in a small class of your own, for example `ConversationManager`, built on the Anthropic Python SDK:

```python
import anthropic

class ConversationManager:
    def __init__(self, client: anthropic.Anthropic, model: str, system: str = None):
        self.client = client
        self.model = model
        self.system = system
        self.messages = []
```

The constructor needs an `anthropic.Anthropic` client and a model string such as `"claude-opus-5-6"`. The system prompt is optional and defaults to `None`. `self.messages` begins as an empty list and collects the user and assistant turns as the chat goes on. That list matters because the Claude Messages API is stateless: unless you use a message thread, the accumulated history is what you send with every request.